Release manager Aiko launches Claude Code sessions in her company's environment by passing `--environment` with its ID. For a smoke test she needs the new session's copy of the code to come from one specific branch. Until now she has written "switch to main first" at the top of every prompt.

The `--ref <branch>` flag states this on the command line. Used together with `--environment`, it bases the new session's checkout on a named ref, such as a branch name:

```bash
claude -p "Run the smoke test" --environment ccpool_abc123 --ref main
```

In this command `ccpool_abc123` identifies the environment and `main` is the ref. Two conditions apply: the flag works with `--environment`, and it requires Claude Code v2.1.224 or later. Aiko should check the version on the machine that runs the command.